**"subagent_type is required" in Claude Code**

```text
subagent_type is required: the general-purpose agent is not available in this session. Available agents: ...
```

This Claude Code error means that Claude called the Agent tool, which launches subagents, without a `subagent_type`, and the session has no general-purpose subagent to fall back on. Two setups cause that. One is `CLAUDE_AGENT_SDK_DISABLE_BUILTIN_AGENTS=1` set in non-interactive mode, which removes every built-in subagent. The other is a main-thread agent whose `tools: Agent(...)` allowlist leaves out `general-purpose`.